**Q: How fast did the eval setup from the Tokyo "evals-for-taste" session turn around results?**

Under 6 hours per model change, according to the description of the Code w/ Claude Tokyo session listed at claude.com/code-with-claude/session/tyo-ext-evals-for-taste. The session covered an eval system, meaning a way of testing and scoring a model's output, that was built from real user projects. It was rubric-driven, so scoring followed defined criteria, and it was replayable, so it could be run again when the model changed. The description names five signals that the system gave within that window: quality, cost, latency, error and token signals. The figure of under 6 hours is the session description's own claim about that particular system.